**Q: My handler catches `execution_time_exceeded` from Claude's code execution tool, but a slow Python cell got past it and showed `detection_timeout` instead. Aren't those the same timeout?**

They're separate. In programmatic tool calling, where sandboxed code calls your request's other tools, each Python cell is limited to 90 seconds of wall-clock time. A cell that runs over comes back as a normal code execution result, with a non-zero `return_code` and a `detection_timeout` status message in its output.

`execution_time_exceeded` is an error code, and the Claude API returns it when a whole tool call goes past the maximum execution time. To catch both cases, keep your error-code check and also inspect `return_code` and the output of ordinary results.